**Early, objective, reversible, debuggable**

Finding a problem before anything has changed is the first thing an author gains by placing a script-checked plan in a Skill's workflow. The verdict comes from a script, which makes it objective. Source files stay as they were however many times Claude reworks the plan, and a failed check yields a message aimed at the particular fault. In Agent Skills, such a plan file, for example `changes.json`, is known as a verifiable intermediate output.